Can a memory store be added to a Claude Managed Agents (beta) session after the session exists? It cannot. AddResource (`POST /v1/sessions/{session_id}/resources`, or `client.beta.sessions.resources.add` in Python and TypeScript) covers only `file` and `github_repository` resources. An application therefore decides on memory before it creates the session, since the `memory_store` resource type attaches at session-create time only, in the CreateSession call.